If a decoded Microsoft Entra token shows `"ver": "2.0"`, the audience app registration for the Claude API is issuing v2.0 tokens, and one wizard setting in the Claude Console must be changed by hand. After choosing **Connect workload** and the **Microsoft Entra** tile, you find v1 preselected, a default meant for tenants with existing registrations that emit v1.0 tokens. Pick **v2.0 (login.microsoftonline.com)** instead. The control that holds this choice is the **Token issuer** selector.